**The functional-vs-ornamental filter**

The functional-vs-ornamental filter is a step in the design patent branch of the infringement-triage skill, part of the ip-legal plugin in anthropics/claude-for-legal. It rests on the rule that design patents protect ornamental features only and that functional features are not protected. If the accused similarity lies in features dictated by function, the skill tells Claude to flag that the overlap may fall outside the patented scope.